Entra Workload Identity is the Entra-mediated way for a workload in an Azure Kubernetes Service (AKS) pod to authenticate to the Claude API. It federates a Kubernetes service account with a user-assigned managed identity. Kubernetes projects a service account token into the pod, at the file path held in the `AZURE_FEDERATED_TOKEN_FILE` environment variable. The AKS cluster's OpenID Connect (OIDC) issuer signs that projected token, so it is not an Entra-issued token.